Ten test requests went out five minutes ago from a library cataloging helper, on behalf of a newly linked branch. The QA engineer checks the Claude Console, sees the counters unchanged, and starts drafting a bug report.

The delay is expected. For apps on Claude Platform OAuth linked billing (beta), the User profiles page lists **Requests**, **Tokens** and **Your spend** for each user profile, the record that represents a customer in the app owner's organization. Those figures aren't live. They refresh about once an hour, and a single request can take a few hours to appear.

The test plan should check the page a few hours after sending traffic. If the library paid for those ten requests, they will add to **Requests** and **Tokens** while **Your spend** stays where it was.